On a veterinary clinic's intake screen, one panel shows the pet and another shows the owner. The Java backend currently gets loose values from Claude and regroups them into two objects by hand.

Composition, meaning one class holding others as fields, removes that step when used with structured outputs in the Claude Java SDK. The SDK derives the JSON schema from the outer class, and composed classes produce nested JSON. The minimal pattern looks like this:

```java
static class A { public String a; }
static class B { public String b; }
static class Composed {
    public A composedA;
    public B composedB;
}
```

```json
{
  "composedA": { "a": "hello" },
  "composedB": { "b": "world" }
}
```

For the clinic, an `Intake` class with a `Pet` field and an `Owner` field yields one nested object per panel. Inheritance would give flat output instead.